**Controlling how much a grader counts in `claude plugin eval`**

To make one check matter more in a run's score, give its grader file a larger positive number than the default `1` in `weight`. To leave a check out of scoring in a two-arm run, which compares the plugin with a no-plugin baseline, set `arm: with-only`. For the reverse, scoring a grader in both arms when Claude Code would otherwise exclude it, set `arm: both`; by default `arm` is unset. The file must also declare `type` and may add that type's options. A file called `graders/uses-skill.md` defines the grader `uses-skill`. Claude Code v2.1.269 or later is needed.